**Q: To be safe I've been repeating every option in each per-tool override of my Claude MCP toolset, since an override replaces the defaults wholesale. Right?**

That repetition is unnecessary. The beta MCP connector merges an `mcp_toolset` one field at a time, so an entry in `configs` overrides only the fields it sets and inherits the rest from `default_config`.

```json
{
  "type": "mcp_toolset",
  "mcp_server_name": "google-calendar-mcp",
  "default_config": {"defer_loading": true},
  "configs": {"search_events": {"enabled": false}}
}
```

The `search_events` entry mentions only `enabled`, so that tool resolves to `enabled: false` plus `defer_loading: true` carried down from `default_config`. All remaining tools get `enabled: true` from the system default and `defer_loading: true` from `default_config`.